Top-level statements, such as creating an `AnthropicClient` and awaiting a Claude API call directly in `Program.cs`, have a fixed position in the file. They come after the `using` statements and before any `record`, `class` or `struct` definition. With the Anthropic C# SDK, a record defined above `var client = new AnthropicClient()` does not compile and raises CS8803 (top-level statements must precede type declarations).

```csharp
using System;
using Anthropic;
using Anthropic.Models.Messages;

var client = new AnthropicClient();
var message = await client.Messages.Create(new MessageCreateParams
{
    Model = "claude-opus-5-6",
    MaxTokens = 1024,
    Messages = [ new UserMessageParam { Content = "Hello, Claude" } ],
});
Console.WriteLine(message);

record Note(string Text);
```